**What a weekly-planning prompt to Claude should contain**

A request asking Claude to plan the week should state three things: the dates to analyze, the places to search, and the format of the output document. For example, a user can name October 21-25 as the range, point Claude to the Outlook calendar and inbox through the Microsoft 365 connector (the integration that links Claude to Microsoft 365 tools), and ask for an overview document covering must-dos, daily structure, remaining preparation, deep-work blocks and email triage.